**We're going the other way and want everyone on Claude.ai sign-in, though a third-party connection is still in our Claude Desktop config. Possible? And what does `any` do?**

Set `deploymentMode` to `1p`. Claude Desktop then always uses Claude.ai sign-in, even where a connection is named. That value also rules out Claude API account sign-in and any setup of the user's own.

The value `any` is the same as leaving the key unset.

Put `deploymentMode` in an MDM profile or the local configuration file, on Claude Desktop 4.16336.0 or later. In an MDM profile, `1p` also blocks a move to an Admin Console organization and makes that profile the device's whole configuration.